**Email feedback on Anthropic's safety measures**

Email feedback is a channel that Anthropic encourages Claude users to use for comments on its user safety measures. Feedback can cover the measures themselves, such as detection models, safety filters on prompts and enhanced safety filters, and it can also cover how those measures are explained to users. Anthropic says this input plays a key role in improving its safety systems, which are not failsafe and may produce false positives or false negatives.